Nobody at the theater box office is awake at 5 AM to type a prompt, yet the ticketing agent is supposed to tally the previous night's sales at that hour. The developer asks where its instructions will come from.

In Claude Managed Agents (beta), a scheduled deployment starts sessions on a cron schedule and carries the opening instruction itself. It requires at least one initial event, either a `user.message` or a `user.define_outcome`, and that event starts each session's work. In the Python SDK it goes in the `initial_events` argument of `client.beta.deployments.create`:

```python
initial_events=[
    {
        "type": "user.message",
        "content": [{"type": "text", "text": "Tally last night's ticket sales."}],
    },
],
```

If the developer writes a deployment file for `ant apply` instead, the text below the frontmatter becomes that `user.message`.